Check 4, titled Source completeness, is one of the readiness checks in the modernize-preflight command of the code-modernization plugin for Claude Code. It searches the legacy code for the stack's equivalents of four things: includes that are referenced but missing (copybooks, headers, imports that resolve nowhere, which it counts and lists by top names), deployment and config descriptors, data definitions (DDL, schemas, record layouts, ORM mappings), and binary-only artifacts such as load modules, jars and DLLs with no source code. Its rationale is that a dependency map is only as good as what is in the tree.